Twenty tool calls in, a conference organizer's sponsor-research agent gets shut off by a counter in the developer's own loop. Often it is halfway through a lookup, and the sales team receives nothing readable.

Task budgets, a beta feature of the Claude API, address this kind of mid-action cutoff. The developer gives `claude-opus-5-6` a token budget for the full agentic loop, meaning all its thinking, tool calls, tool results, and output. The model receives a running countdown, uses it to prioritize work, and finishes gracefully as the budget is consumed, for example by summarizing findings or reporting progress. The budget is advisory: the model regulates itself against it.

The request needs the beta header `task-budgets-2026-03-13` and this setting, shown as a Python SDK argument:

```python
output_config={"task_budget": {"type": "tokens", "total": 64000}}
```